**Q: Our Claude Desktop on 3P laptops already have a Claude Code policy from last year. I was going to ship a separate file just for the Auto mode rules and let them stack. Fine?**

Don't count on them stacking. By default, Claude Code reads most keys from one managed source, so a second source is either ignored or hides the first. Your new Auto mode rules might be ignored, or your existing policy might be hidden.

If a device already has a Claude Code managed-settings file, a profile, or an `HKLM` registry policy, add the `autoMode` block to that existing source. The `autoMode` block holds the lists, such as `environment` and `allow`, that tune the Auto mode safety classifier.